**Who can write in Anthropic's legal agent templates**

Only one subagent per template is given the `Write` tool, and it is the writer listed last among that template's leaf workers (the subagents under its orchestrator). The rule holds across regulatory feeds, contract renewals, data rooms, product launches and court dockets. Those five subjects correspond to `reg-monitor`, `renewal-watcher`, `diligence-grid`, `launch-radar` and `docket-watcher`, which together make up the set of Claude Managed Agent templates in Anthropic's anthropics/claude-for-legal repository.